Claude has no terminal in which to answer a confirmation prompt, which affects how it provisions the Slack × Claude Managed Agents bridge from anthropics/claude-quickstarts. The project's CLAUDE.md therefore has it pass `--yes`, or `--dry-run` when the plan should be displayed before anything else. The same instructions say to list directories by name, such as `agents environments`, instead of using `.`. All of these rules concern the `ant` CLI's `ant apply` command.